A city parking authority has three small teams, one writing PHP, one Ruby and one Rust. All three need Claude to return appeal letters as the same record, and each asks how its language should hold the shared schema.

Claude's structured outputs make a response follow a JSON schema sent with the request. Each SDK accepts that raw schema as ordinary data in its own language: an associative array in PHP, a nested hash with symbol keys in Ruby, and a `serde_json` `json!({...})` value in Rust. One property looks like this in each:

```php
'plate' => ['type' => 'string'],
```

```ruby
plate: { type: "string" }
```

```rust
"plate": { "type": "string" },
```

Whichever form is used, the full schema travels in the `format` of the output config. Every object in it needs `additionalProperties` set to `false`, and unsupported schema features return a 400 error.